# How to clear access problems before a first Claude Code session on Google Cloud's Agent Platform

Work through these steps to prepare a project on Google Cloud's Agent Platform (formerly Vertex AI) for Claude Code.

**1. Grant the IAM permission.** Assign `roles/aiplatform.user`. The role contains `aiplatform.endpoints.predict`, the permission needed to invoke models and to count tokens. To grant less, build a custom role with just that permission.

**2. Provide credentials.** Create Application Default Credentials with:

```bash
gcloud auth application-default login
```

Alternatively, set `GOOGLE_APPLICATION_CREDENTIALS` to the file path of a service account key. These are also the two fixes for the error "Could not load the default credentials".

**3. Enable the models and match the location.** Each model you plan to use should show as Enabled in Model Garden and be available in the location you specify. Don't assume that a specific region carries it: some models exist only on `global` or on multi-region locations such as `eu` and `us`. Repeat both checks whenever a "model not found" 404 appears.

**4. Cover both models in a region.** Besides the primary model, Claude Code runs a small/fast model for background tasks. If a regional endpoint returns 429 errors, confirm that the region supports the two of them, and consider `CLOUD_ML_REGION=global` for better availability.

**5. Review quota.** The Google Cloud Console shows current quotas and accepts requests for an increase.

**6. Verify.** Start Claude Code and run `/status`. The `API provider` line should read `Google Vertex AI`, and the `GCP project`, `Default region` and `Model` lines show your project ID, region and resolved model.